Intuit's proprietary tax knowledge engine is paired with Claude in the TurboTax filing experience. According to Anthropic's case study, Intuit combines Claude's natural language capabilities with this engine, and the result for consumers is more comprehensive, precise and helpful explanations powered by generative AI. The case study says these explanations are provided throughout the tax filing experience.